**To look up November's project names, I planned to send `ending_date=2026-11-30`. That includes the last day, right?**

No. On the Claude Enterprise Analytics API endpoints Get Chat Project Usage and Get Project Usage, `ending_date` is exclusive, so the date you give is not part of the range. Ending on `2026-11-30` would cut off November 30. For all of November 2026, send these two parameters:

```
starting_date=2026-11-01
ending_date=2026-12-01
```

Watch the parameter names too. These two endpoints take `starting_date` and `ending_date`, while the Usage and Cost Analytics API cost report whose project IDs you are naming uses `starting_at` and `ending_at` with timestamps such as `2026-11-01T00:00:00Z`. Grouping that cost report by project is in beta, for Claude Enterprise organizations with access to project tags.